**Some examples pass `content` as plain text and others as a list of objects. Which one is correct?**

Both are. In the beta Claude Messages API (`POST /v1/messages`), the `content` of an input message may be a single string or an array of content blocks, where each block has a specific `type`. The string form is shorthand for an array holding one block of type `"text"`, so these two messages are equivalent:

```json
{"role": "user", "content": "Hello, Claude"}
```

```json
{"role": "user", "content": [{"type": "text", "text": "Hello, Claude"}]}
```

Since a string stands for just one text block, use the array form when a message needs other block types, such as `image` or `document`.